**`./mvnw clean install` and the two ways to run the Java MCP chatbot**

`./mvnw clean install` builds brave-chatbot, the Java Spring AI example client for the Model Context Protocol (MCP). After the build, the packaged jar can be launched directly:

```bash
./mvnw clean install
java -jar ./target/ai-mcp-brave-chatbot-0.0.1-SNAPSHOT.jar
```

The alternative is to run it through Maven:

```bash
./mvnw spring-boot:run
```

Either command starts an interactive chat session in which the user can ask questions.